**A user-messaging tool for Claude Sonnet 5.5**

A user-messaging tool is a tool that the developer gives Claude Sonnet 5.5 so that it can send the user exact text partway through a long turn. Typical content is a code snippet or a question the model needs answered. The prompt should tell the model to reserve the tool for content of that kind. Its declaration belongs in the first request of the session, which keeps the `tools` list (`Tools` in C# and Go) from changing later.